**Failures per minute** is an average of webhook failures taken over the last 2 minutes. It belongs to the endpoint health area for Inference hooks, the Claude Enterprise feature that asks your AI security server for allow or deny verdicts. Every failure goes into the figure, including network and DNS errors, which never trip the circuit breaker (the mechanism that stops enforcement after sustained failures attributable to your server). The number can be high while **Circuit breaker tripped**, the field for the most recent trip, is empty.